Marta works in IT at an architecture firm, and a colleague has asked her a simple question about one of the firm's Claude projects: what has been attached to it? She has the project's identifier and wants to get the answer with a request from a script.

Anthropic's Compliance API has an endpoint for this, called List project attachments. It lists the files and documents attached to a project. The method is GET, and the project is named in the path:

```
GET /v1/compliance/apps/projects/{project_id}/attachments
```

Marta replaces `{project_id}` with the identifier of the project she was asked about. Because the identifier is part of the URL, each request concerns one project. The listing covers both kinds of attachment, files and documents, so this one endpoint answers her colleague's question.